Weekly Prep Brief is a feature of the Common Room plugin for Claude that generates a briefing on upcoming calls. According to the plugin's listing in the Claude marketplace, the briefing covers every external call in the next seven days. Its contents are company context, attendee profiles, signal highlights, and recommended objectives.